An analytics vendor runs its reporting assistant on both the Claude API and Claude Models on Google Cloud (Anthropic managed). Its customers' safety data is to sit in the vendor's own bucket, and a developer has started two separate spreadsheets of permitted models, one per platform.

One list is enough. The arrangement is Enterprise Frontier Safeguards (EFS) for customer traffic, in beta on the Messages API, and these two platforms support the same 16 models for it:

- Claude Fable 5.2, 5.1 and 5
- Claude Opus 5.6, 5.5, 5, 4.8, 4.7, 4.6 and 4.5
- Claude Sonnet 5.6, 5.5, 5 and 4.6
- Claude Haiku 5.5 and 4.5

The developer can merge the spreadsheets into a single allowlist for both deployments. It should not be reused for Claude Models on Google Cloud (Google managed), which lists only the three Fable models.